**The deposit account in a TRES AP/AR match**

The tres-invoice-bill-matching skill, part of the TRES Finance plugin for Claude Code, links a blockchain transaction in the TRES ledger to an invoice or bill in a connected ERP. The `matchApAr` mutation makes that link, and each match carries a `depositAccountId`.

According to the skill, this value identifies an ERP integration account: the general ledger (GL) account in Xero, QuickBooks Online or NetSuite that the bill will post against, such as "Cash and cash equivalents". It is not a TRES internal or wallet account. The foreign key points at `schema_integrationaccount`, and the value is found on `ErpBill.depositAccount` or `ErpInvoice.depositAccount` as `IntegrationAccountQuery { id name type value }`.

Claude is told to look for a pre-set account first, at `erpBills.results[].depositAccount.id` or `erpInvoices.results[].depositAccount.id`. A non-null id is used without a prompt and is only mentioned in the summary. When none is set, Claude queries `integrationAccount(integration: <erpId>, first: 100)` and lists the ASSET-type accounts (cash, wallet and crypto GL accounts) by number for the user to choose from.

The skill warns against one query here. `paymentToInternalAccounts` maps wallet to asset on the TRES side and is useful for payout workflows, but it does not supply `depositAccountId`.

The resolved id then goes into the match call:

```graphql
mutation Match($entityType: String!, $matches: [SubTxMatchInput]!) {
  matchApAr(entityType: $entityType, matches: $matches) {
    results { subTxId entityId depositAccountId }
  }
}
```

Within each `SubTxMatchInput`, `depositAccountId` is an integer and `subTxId`, the sub-transaction's ID, is a string. `entityType` is `"invoice"` or `"bill"` in lowercase, since uppercase is rejected with `Invalid entity_type`.